Step 4 of `/deposition-prep`, a skill in the litigation-legal plugin of Anthropic's claude-for-legal GitHub repository, is called "Write the outline." In this step Claude fills in a markdown template to produce the deposition outline for a witness. The first element of the template is a work-product header. Its wording is not fixed in the template: it comes from the `## Outputs` section of the plugin's config and differs by the user's role.

```markdown
[WORK-PRODUCT HEADER — per plugin config ## Outputs — differs by role; see `## Who's using this`]

# Deposition Outline: [Witness Name]
```